A research agent that searched the web on the hosted Claude Managed Agents service will find that ability missing after a move to a self-hosted server with default settings. The restrictions defined on the agent for web search and web fetch will govern its reading as they did before, but only once the operator switches on the server's web tools, `web_search` and `web_fetch`. Switching them on means queries and URLs may take session text to the inference provider's search service and to visited sites.